Lena maintains an onboarding tool for a university department that uses Claude Enterprise. To read the second batch of people in an access group, she guessed at `page=2`, the way many websites number their results.

In the List RBAC Group Members endpoint of the Claude API, `page` is not described as a page number. It is an optional string query parameter meant to carry the `next_page` token from the previous response. Lena leaves it off her first request, reads `next_page` from the reply, and sends that value back:

```bash
curl "https://api.anthropic.com/v1/organizations/rbac_groups/$RBAC_GROUP_ID/members?page=$NEXT_PAGE" \
    -H 'anthropic-version: 2026-10-21' \
    -H "Authorization: Bearer $ANTHROPIC_API_KEY"
```

Here `$NEXT_PAGE` is her shell variable holding the token. The request returns the following page of members. Only Claude Enterprise organizations have access to the RBAC Groups API.